**Q: I've been logging quite a lot in `history.md`, and a few of those items would be handy in my timeline. Does the litigation-legal /chronology skill bring them over, or is there something I need to do?**

You need to add them yourself. Under the /chronology skill in the litigation-legal plugin (Anthropic's anthropics/claude-for-legal repository), the default in the in-house `--matter` mode is that the two files stay separate. `history.md` holds counsel's running log of decisions, updates, procedural milestones and internal strategy notes, while `chronology.md` holds the advocacy-facing timeline of facts. Counsel who want history events in the chronology can paste them in.